Before editing a schedule in Zoom, a cautious systems administrator at a logistics company wants to see which routing designs and agent lines are tied to it. He has the same question about a set of shutdown dates.

In the Zoom Contact Center API, both business hours and closure sets have GET endpoints that list their flows and their queues. The Zoom plugin's reference in Anthropic's knowledge-work-plugins repository gives four of them under Operating Hours:

```
GET /contact_center/business_hours/{businessHourId}/flows    listBusinessHourFlows
GET /contact_center/business_hours/{businessHourId}/queues   listBusinessHourQueues
GET /contact_center/closures/{closureSetId}/flows            listClosureSetFlows
GET /contact_center/closures/{closureSetId}/queues           listClosureSetQueues
```

He calls the first pair with the schedule's `{businessHourId}` and the second pair with the `{closureSetId}`, each under `https://api.zoom.us/v2`, then reviews the results before making changes.